**`data_refreshed_at` and the slower update cycle**

`data_refreshed_at` appears in every response from Claude's beta Usage and Cost Analytics API. Usage later than that timestamp is missing or partial, and usage before it isn't guaranteed to be complete either. The API updates more slowly than its predecessor: data typically refreshes within 4 hours and can need as long as 24 hours. On the legacy Usage and Cost API, usage data typically appeared within about 30 minutes, and cost data was daily.